To conform with the NIH Policy on Inclusion of Women and Minorities as Participants in Research Involving Human Subjects, and to reach its target sample size, a trial needs specific strategies for recruiting and retaining historically under-represented populations. Writers state how many women and minorities they expect to recruit. Leaving either group out is treated as a rare occasion that calls for justification. These instructions come from "Strategies for Recruitment and Retention," Section 5.5 of the NIH/FDA clinical trial protocol template in Anthropic's Clinical Trial Protocol skill.